**Which Common Room skill answers "did that go through"?**

Follow-up questions like "did that go through" or "why did [contact] fail" go to the same skill as bulk requests such as "run a call blitz on [signal]", "push [segment] to the call list", "export [contacts] to Salesforce", "enroll [contacts] in [sequence]" and "put everyone who [signal] into [sequence]". All seven appear as triggers in the description of contact-actions, a skill in the partner-built Common Room plugin in the anthropics/knowledge-work-plugins repository.